**Cache TTL in Claude prompt caching**

The TTL, or minimum lifetime, of a Claude API prompt cache entry is 5 minutes by default. Each use of the cached content refreshes that lifetime. Anthropic also offers a 1-hour TTL for cases where 5 minutes is too short. The cache cannot be cleared manually. Cached prefixes expire on their own after a minimum of 5 minutes of inactivity.